`just-zoomit/zoom-websockets` is a GitHub repository that holds a Node.js sample of a Zoom WebSocket integration using Server-to-Server (S2S) OAuth. The `setup-zoom-websockets` skill, part of the partner-built Zoom plugin in `anthropics/knowledge-work-plugins`, lists it among its official and community sample repositories with the description "WebSocket sample with S2S OAuth". The address is https://github.com/just-zoomit/zoom-websockets.